**What the multiple-breakpoint pattern is for**

The multiple-breakpoint pattern in Claude prompt caching puts `cache_control` on several blocks so that sections updating at different frequencies are cached independently. Two breakpoints can, for example, separate system instructions that rarely change from RAG (retrieval-augmented generation) context that changes daily. The pattern also gives explicit control over what gets cached for cost optimization. It works well for RAG applications with large document contexts, agent systems that use multiple tools, long-running conversations that need to maintain context, and applications that optimize parts of the prompt independently.